**So I've got a teammate's PR open on GitHub and hoped to point `/steward` at it by number and let Claude babysit it. Doable?**

Pointing by number works, but watching a teammate's pull request doesn't. On GitHub, Claude Code's `/ship` and `/steward` both accept a pull request number or the pull request's URL and work on that pull request:

```
/steward 41
```

For a watch, the ongoing work in which Claude handles failing checks, merge conflicts, and comments and pushes fixes, two conditions apply. The pull request has to be your own, and its branch has to be checked out. This argument is for GitHub.